**Which HTTP status goes with a deny in Inference hooks?**

200, the same status as an allow. The JSON body carries the decision in its required `action` field, which is either `"allow"` or `"deny"`:

```json
{
  "action": "deny"
}
```

An AI security server for Inference hooks (Claude Enterprise organizations only) can't signal a deny any other way. If it returns a non-200 status, a body that can't be parsed, or an `action` with some other value, Anthropic counts the exchange as a webhook failure. A webhook failure is not a deny. Your organization's failure handling setting applies instead of a verdict, and it determines whether the request is blocked or proceeds without inspection.